**Building and pushing the riv2025-long-horizon-coding-agent-demo image**

The Docker image of Anthropic's archived `riv2025-long-horizon-coding-agent-demo` is pushed to ECR. Its registry address, written `<ECR_URI>` below, comes from `make show-config`. The remaining commands log in to ECR in `us-east-1` with the `default` profile, build for `linux/arm64`, and push the `latest` tag.

```bash
make show-config   # look for ECR_URI

aws ecr get-login-password --region us-east-1 --profile default | \
  docker login --username AWS --password-stdin <ECR_URI>
docker build --platform linux/arm64 -t <ECR_URI>:latest .
docker push <ECR_URI>:latest
```